**A quarterly report generator that keeps forgetting the house format**

A developer at an accounting firm has a folder holding a report template, a cleanup script and two pages of formatting rules. Each time Claude drafts a quarterly report, she pastes pieces of the folder into the chat by hand.

Agent Skills on Claude Platform fit this case. They are modular capabilities that extend what Claude can do. One Skill packages three things: instructions, metadata, and optional resources such as scripts and templates. Her formatting rules become the instructions in the body of the Skill's `SKILL.md` file. A name and description in that file's YAML frontmatter form the metadata. The template and the cleanup script are bundled as resources.

Once the Skill is available in her environment, Claude uses it automatically when a request is relevant, such as a request for a quarterly report.